A bookkeeping tool's invoice agent seems to quit halfway. Its Java loop stops reading as soon as the session goes idle, and jobs that pause for approval never finish.

In Claude Managed Agents, a session idle event carries a stop reason, and idle does not always mean done. A stop reason of `requires_action` says the session is waiting on the client. The loop should keep streaming and answer each paused call at that call's own event, such as the tool use event. It should break on idle only for other stop reasons. With the Anthropic Java SDK's beta sessions API:

```java
for (var event : stream) {
    // answer paused tool calls when their events arrive
    if (event.isSessionStatusIdle()
        && !event.asSessionStatusIdle().stopReason().isRequiresAction()) break;
}
```

The `stream` comes from `client.beta().sessions().events().streamStreaming(session.id())`, and iterating it directly needs SDK 3.3.0 or later. This check applies on a first connection and after a reconnect.